Getting a first agent into daily use fast is something Anthropic says it has seen certain deployment patterns achieve. Those patterns, together with access, controls and oversight, make up its account of what standing up an agent in a financial services environment requires. Anthropic covers all four in a webinar that is available on demand, titled "Claude for Financial Services: Putting agents to work."